An accountant returns from lunch to find that Claude has restarted on a newer version. His administrator is surprised, because she turned off automatic updates that same morning.

In third-party (3P) deployments, Claude Desktop v4.23118.0 (2026-11-05) changed downloaded updates on macOS and Windows to install sooner. Claude restarts by itself after ten minutes in which no Claude window is in use and no task is running, and a lunch break easily meets that condition. The administrator's setting, `disableAutoUpdates`, stops new downloads, but an update that is already downloaded still installs. If the accountant's computer had fetched the update before she applied the setting, the restart was expected. To hold computers on a version, she needs the setting in place before the download happens.